**I assumed Office agents would scrub prompt text before sending telemetry to our collector, and that we'd get Claude's full replies. Is that right?**

Both assumptions are backwards. A custom OpenTelemetry collector for Office agents receives all span attributes (the data fields attached to each step in a trace), and none of them are redacted or filtered. That includes the attributes carrying user-generated content: prompt text, tool inputs and outputs, document URLs, and filenames. Your organization owns this data.

Assistant response text, on the other hand, is not included in the emitted span data. Your traces will show what a user typed and what tools received and returned, but not the reply the assistant wrote. Custom collectors are available to Claude Enterprise organizations and to direct-provider deployments (Amazon Bedrock, Google Vertex AI, or a gateway).